Claude rewrote a configuration module that Dmitri never mentioned, and he wants to know what led to it. His teammate Hana has a lighter wish: to read Claude's reasoning as it works without scrolling past each operation.

The Code tab of Claude Desktop has a transcript view mode for each of them. Dmitri should use **Verbose**, the mode for debugging why Claude took a particular action, because it shows every tool call, file read, and intermediate step along with Claude's thinking.

Hana should use **Thinking**, which lets her follow the reasoning while tool calls stay collapsed into summaries. It shows up in the menu only after Claude has produced thinking in the session she is viewing. Both of them switch under **Transcript view** in the **⋯** menu after the session title, or press **Ctrl+O** on macOS or Windows.